Querying and managing a backlog, writing product requirements documents (PRDs) that rest on real customer evidence, and ranking work across several workspaces and portfolios are tasks that Claude can take on while the user stays inside their AI workflow. That is the claim made in the Claude marketplace listing for Craft.io, a product management platform, and the component it credits is the Craft.io MCP (Model Context Protocol) server.